At a publishing house, the production team works in Claude Desktop on 3P while the editors reach Outlook and SharePoint through claude.ai in a browser. Ngozi, the administrator, has just restricted the Microsoft 365 connector app to a list of named people and wonders whether one change covers both groups.

There is a second app to update. Ngozi required assignment on **M365 MCP Server for Claude**, the Microsoft Entra app of Anthropic's remote Microsoft 365 connector, so that only assigned users get a token and only administrators can consent to its permissions. When people in the tenant also use the connector in claude.ai, the same change should be made on **M365 MCP Client for Claude**.

She makes it in the same order: add the users or groups under **Users and groups** first, then open **Properties** and set **Assignment required?** to **Yes**.